The current `anthropic` version of a project has two readings, and an upgrade of the Claude API's Python SDK checks both. The declared one is the `anthropic` requirement written in manifests such as `pyproject.toml`, `requirements*.txt` or `Pipfile`. The installed one comes from the project's environment, if an environment is available, and this command prints it:

```bash
python -c "import anthropic; print(anthropic.__version__)"
```